Suppose a task on the Claude API needs many tool calls and you don't want each one to pass back through the model. Claude can instead write a program, run it in a code execution container, and have the program call your tools. The name for this arrangement is programmatic tool calling. It replaces the pattern of one model round trip per tool call with calls issued from code that Claude wrote.